**I track cache hit rate as my proxy for agent cost. Two setups with the same rate should cost about the same, correct?**

No, and Anthropic's long triage runs on Claude Sonnet 5 (August 19, 2026) give a counterexample. Two context levers, the prune (rewriting oversized search results) and context editing (clearing tokens past a trigger size), each ended with 85% of prompt tokens read from the prompt cache. Against the same job with no lever, the prune cost 39% less while context editing cost 4% more, a change small enough that Anthropic counts it as none. The overall share also hides variation within a run: with the prune, cache reads were 89% on the first request after a task boundary and 81% on the other requests.